# Decision guide: organization-wide or group-based Claude Code settings

Claude Code server-managed settings, which Owners edit on claude.ai under **Organization settings > Claude Code > Managed settings**, can run in two modes. Organization-wide mode delivers a single configuration to members. Group-based mode delivers a separate configuration to each group.

**Is group-based mode available?** It requires an Enterprise plan. If the organization has HIPAA enabled, group configurations aren't offered yet, and the organization-wide configuration is the one to use.

**Do the groups exist?** A configuration can only be attached to an existing group. Sync groups from the identity provider through SCIM, or manage them as custom groups in the admin console.

**Does preparing group configurations disturb anyone?** No. Members stay on the organization-wide configuration until an admin clicks **Switch to group-based configurations** in the banner at the top of the Managed settings page and confirms, which leaves room to build and test everything beforehand. Once the switch is confirmed, delivery takes up to about an hour. Keys that apply only at the next launch are the exception.

**Can the decision be reversed?** Yes. The same banner switches back to organization-wide mode. The organization-wide configuration then applies again, if the organization has one, and the group configurations are kept rather than discarded.

**Is the goal to limit models in Cowork?** Then the mode is irrelevant. On Enterprise plans, an `availableModels` list from server-managed settings isn't applied by claude.ai to Cowork under either mode.

Choose group-based mode when an eligible Enterprise organization needs different Claude Code settings for different groups, and stay organization-wide when one configuration suits all members.